`ANTHROPIC_API_KEY`, the variable from which the Claude Platform `ant` CLI reads its API key, can be set persistently with a command that depends on the shell. In zsh, append an export line to `~/.zshrc` and reload the file:

```bash
echo 'export ANTHROPIC_API_KEY=sk-ant-api03-...' >> ~/.zshrc
source ~/.zshrc
```

Bash uses the same two commands with `~/.bashrc`. On Windows, `setx` does the job, and the change takes effect only after you open a new terminal:

```powershell
setx ANTHROPIC_API_KEY "sk-ant-api03-..."
```